**Customer-managed encryption keys through the Admin API: an overview**

A customer-managed encryption key (CMEK) is an encryption key that an organization creates in its own cloud key service and attaches to a Claude Platform workspace. On Claude Platform, the Admin API sets one up in three calls, made in a fixed order. The first call creates an *external key*, the record that points to the organization's key. The second call validates that external key. The third attaches it to a workspace.

Administrators who know the Claude Console will recognize two of these steps. The **Add key** action in the Console does the same job as creating an external key through the API, and the **Verify** action does the same job as validating it.

This three-call route is not for every deployment. Customers on Claude Enterprise, Claude Platform on AWS, or Claude Models on Google Cloud (Anthropic managed) follow the CMEK setup steps written for their own product.

Three conditions must hold for the organization before the first call:

1. CMEK has been turned on for the organization.
2. The Compliance API is on.
3. Anthropic has approved the organization for Access Transparency.

The key itself also has to exist beforehand. It is created in AWS KMS, Google Cloud KMS, or Azure Key Vault, and the values that the provider's setup steps say to copy should be kept for the create call. That call names the provider in the `type` field of its `provider_config` object: `"aws"` for AWS KMS, `"gcp"` for Google Cloud KMS, and `"azure"` for Azure Key Vault.